**I'm new to the AI Governance plugin. What does a `matter.md` file actually contain?**

In the ai-governance-legal plugin from Anthropic's claude-for-legal repository, `matter.md` describes one client or engagement, and the matter-workspace skill supplies a template for it. At the top is a work-product header that differs by role, following the `## Outputs` part of the plugin config. Four fields come next: Slug, Opened (a date), Status, and Confidentiality, which is standard, heightened or clean-team.

Six sections follow: Parties, Matter type, Key facts, Matter-specific overrides, Related matters, and Notes on confidentiality. Key facts is meant to be 2–5 sentences covering what the matter is about, who the stakeholders are, what's at stake, and what makes it different from the default playbook.